**User profiles: one per linking organization**

User profiles are records in your own organization, each standing for one of your customers. In Linked billing, a Claude Platform OAuth beta, every customer Claude organization that will link needs its own profile. The create request takes a name and `reference_id`, which is the ID that your system already uses for that customer, such as `cust_2abc3def`. Where you have a profile for the customer already, skip creation.